Code that builds Claude API requests and parses responses needs no structural rewrite on account of how text is tokenized, but numbers expressed in tokens need another look. A token budget or measurement taken on Claude Haiku 4.5 no longer describes the same amount of text once the model is Claude Haiku 5.5. That split, with shapes unaffected and token quantities shifted by roughly 30 percent, is the effect of the newer tokenizer that Claude Haiku 5.5 uses.